Deletion is the default edit for sampling keywords when Claude API code moves from version 0.x to 1.x of the `anthropic` Python SDK. The 1.x method signatures no longer include them, so leaving one in place produces a `TypeError`. This covers `temperature`, `top_p` and `top_k` on `create()`, `stream()` and `parse()`, under both `messages` and `beta.messages`, as well as on `beta.messages.tool_runner()`.

```python
# Before
client.messages.parse(..., output_format=Order, temperature=0.2, top_k=40)

# After
client.messages.parse(..., output_format=Order)
```